A language-school startup's tech lead is filling in a launch checklist for automatic cleanup of an agent's saved notes. The blank rows cover availability, request headers and how long conversations are kept.

The feature is Dreams in Claude Managed Agents, which reorganizes a memory store using past session transcripts. The rows read:

- **Availability:** research preview on the Claude API. Access must be requested at https://claude.com/form/claude-managed-agents.
- **Beta headers:** two of them, `managed-agents-2026-04-01` and `dreaming-2026-04-21`.
- **Zero data retention (ZDR):** not eligible, with one exception for self-hosted Managed Agents under Legacy ZDR.
- **Transcripts:** sessions are stateful resources, so their transcripts persist until deleted.

The first task on the lead's list is therefore to submit the access form.